Support at a camping-gear rental firm files a bug: the new packing-list page fails on every attempt. The developer confirms that the key works from the server and that the page sends `anthropic-dangerous-direct-browser-access: true`. The Claude API still answers with a 401 `authentication_error`.

The message text identifies the cause. It begins:

```
CORS requests are not allowed for this Organization
```

That wording means an organization or workspace setting is blocking requests sent from browsers. Settings with this effect include legacy zero data retention (Legacy ZDR) and HIPAA readiness. The credential is valid, so replacing it changes nothing. The browser-access header doesn't lift the block, and no setting in the Claude Console overrides it.

The block covers only requests with an `Origin` header, which server-side clients normally omit. The developer should have the page call the firm's back end, which makes a new request to Claude.